The fhir-developer-skill in Anthropic's anthropics/healthcare repository assigns three HTTP status codes to successful FHIR API operations. `200 OK` answers a successful read, update or search. `201 Created` answers a successful create, and the response should include a `Location` header. `204 No Content` answers a successful delete. The skill is the FHIR API development guide of the Claude for Healthcare plugin.